No brand setting is to be written to the business profile in Anthropic's Small Business plugin until the owner has seen it and said yes. The values shown for approval are Website, Brand colors, Logo and Output preference, plus the name and id of the Canva brand kit if Canva is the preference. After approval, just those entries in the `## Business context` block change, under the exact field names listed in `smb-onboard/reference/onboard-checklist.md`. Other fields stay untouched and silent overwrites are forbidden. This is the final step of the brand-style skill.